**One dictionary that keeps the history tidy**

For a chess-coaching site, deep position analysis takes minutes, and the history code has grown a tangle of flags about what was appended last. Anthropic's Python sample loop for async tools (background tool calls on the Claude Messages API, here with `claude-opus-5-6`) needs only a dict keyed by `tool_use_id`:

```python
last_results: dict[str, ToolResultBlockParam] = {}

def add_response(content: list[ContentBlock]) -> None:
    if content:
        messages.append({"role": "assistant", "content": content})
        last_results.clear()

def add_results(results: list[ToolResultBlockParam]) -> None:
    if last_results:
        messages.pop()
    for result in results:
        last_results[result["tool_use_id"]] = result
    messages.append({"role": "user", "content": list(last_results.values())})
```

A non-empty `last_results` means that the final message already holds results, so `add_results` removes it and rebuilds it, overwriting any call's older entry. Only a response with content gets stored and resets the dict; an empty one changes nothing. The loop calls the API directly, because the SDK's tool runner doesn't support async tools.